**Q: Syracuse's Claude usage numbers?**

Anthropic's case study on Syracuse University's Claude Enterprise deployment reported four main adoption figures:

- Among licensed users, the weekly active usage rate was 80-90%.
- The majority of conversations included file uploads rather than text-only prompts.
- From October through April, student peak daily active users grew 394% and staff grew 214%, with steady increases across all categories of user.
- Of the 139 members of the university leadership team, 123 were actively using Claude.

Anthropic described the leadership figure as a signal of top-down institutional commitment. The growth period starts in the month of the rollout, since Syracuse issued Claude licenses to all students, faculty, and staff in October 2025.